**Why the date window is examined before other mismatches**

Most large mismatch counts trace back to a gap in date windows. If that gap goes unnoticed and the remaining seven kinds of mismatch are reported anyway, people end up hunting for problems that are not real, so the date window class comes first. It is one of eight classes into which all unmatched records are sorted, each shown on its own with a count and example rows. The definitions live in `reference/mismatch-classes.md`, used in Step 6 of the Claude for Manufacturing plugin's `data-consolidate` skill.